**A brewery wants its own environment, and must pick a price**

Fermentation planning at a craft brewery depends on a custom software stack, so its developer wants Claude's scripts to run on the brewery's own machines. Two designs are on the whiteboard, and both promise total control.

Both are self-hosted forms of programmatic tool calling, the pattern in which Claude writes code that calls your tools. Control does not separate them, since each gives full control over the environment. Cost and risk do:

| | Client-side direct execution | Self-managed sandboxed execution |
|---|---|---|
| Where code runs | Locally, in the application | In a restricted container |
| Effort | Minimal re-architecting | Complex to build and maintain |
| Safety | Untrusted code outside a sandbox | Safe |

The direct route suits an application that can safely run arbitrary code, and its tool calls can be vectors for code injection. The sandbox suits cases where security is critical. Both are meant for when Anthropic's managed version doesn't fit.